A nightly job on an Azure VM Scale Set summarizes warehouse stock reports with Claude, signing in with its managed identity. The developer finished the Claude Console's **Connect workload** wizard, and the issuer address and audience both match the token. The exchange still returns `401` `Authentication failed`.

The token's lifetime is a likely cause. Azure managed identity tokens carry up to 24 hours between `iat` and `exp`. In Workload Identity Federation, the federation issuer (Anthropic's record of the Microsoft Entra tenant) caps accepted lifetimes with `max_jwt_lifetime_seconds`. Both the wizard's value of `7500` and the 1-hour default are too short for such tokens.

The fix is to open the **Issuers** tab on the Workload identity page, edit the issuer, and raise the value to `86400`. The Admin API can update it too.

```json
{
  "name": "azure-prod-tenant",
  "issuer_url": "https://login.microsoftonline.com/<TENANT_ID>/v2.0",
  "jwks": { "type": "discovery" },
  "max_jwt_lifetime_seconds": 86400
}
```